Fetching a document, searching a ticket tracker and reading a dashboard all leave the connected application as it was, and in Claude Enterprise these actions fall under a connector's read access. Filing a ticket, editing a page or adding a new entry alters the application, possibly overwriting existing information, with Claude acting as the member. That higher-risk level is called write access.